Checks A10 and A11 close Part A, the binding-validation part of Anthropic's binder-gauntlet skill. A10 (pose persistence) reports interface-contact persistence and pose RMSD spread across seeds, predictors and optionally short molecular dynamics (MD). MD serves as a red-flag screen only, since the skill's authors know of no published evidence that it raises hit rates beyond A1-type re-prediction filters. A11 (physics-lite interface metrics) reports buried solvent-accessible surface area (SASA), shape complementarity, interface H-bonds and salt bridges, buried unsatisfied polar atoms and interface hydrophobic fraction, all labelled uncalibrated if no Rosetta or FoldX is used.